Marco, a backend developer, signs in to Claude Enterprise in Claude Desktop after his company leaves its cloud provider setup. His platform team notices that his Code sessions still use the company's Claude apps gateway, even though the desktop configuration was changed.

This is expected under certain conditions, because Claude Code has managed settings of its own, separate from Claude Desktop's configuration. Code in Claude Enterprise goes on using the gateway in any of three cases:

- Claude Code's managed settings set `forceLoginMethod` to `"gateway"`.
- Those settings set `forceLoginGatewayUrl`.
- The computer has no Claude Code managed settings, and the user signed in to the Claude apps gateway in Claude Code.

The team should therefore inspect Claude Code's managed settings on Marco's machine. If none exist there, his own earlier gateway sign-in in Claude Code explains the behavior.